An unset `inference_geo` leaves a Claude Managed Agents (beta) agent without a fixed inference geography. The field, which lives in the agent's `model` object and accepts `"us"` or `"global"`, acts as a pin when present. When it is absent, every model request follows the default inference geo of the workspace, taken at the time that particular request is served. The geo is therefore decided request by request, not once when the agent is created.